**Q: I assumed the MakeBox for GoHighLevel plugin for Claude locks you to a single GoHighLevel location. Is that right?**

No. The plugin includes a skill called `makebox-ghl-agency`, which can switch among GoHighLevel locations. It also inspects agency-level resources. Both abilities come with a limit in the plugin's Claude marketplace listing: the agency-level resources it inspects are authorized ones, and the locations it switches among are permitted ones. An agency user with three permitted locations could therefore move between those three through this skill. Switching is relevant to the plugin's other skills too, since several of them, such as `makebox-ghl-ai-agents` and `makebox-ghl-calendar-sales`, are described as working in an authorized location.